A pilot that cannot grow past its test users

Deepa, a consultant, set up a Google Cloud project that sits outside any Google Workspace organization. She configured in-app Google sign-in for Claude Desktop on 3P with Google Cloud's Agent Platform (formerly Vertex AI), tried it with a handful of test users, and now wants to open it to the client's whole research team.

Her project's situation decides the next step. When the project is not in a Workspace organization, the OAuth consent screen must use the **External** user type. The sign-in flow requests this scope:

```
https://www.googleapis.com/auth/cloud-platform
```

Google classifies an app that requests it as using a sensitive scope. Publishing Deepa's app beyond test users therefore requires Google's OAuth verification process. A project inside a Workspace organization could use the **Internal** type, which needs no verification and is strongly recommended for enterprise deployments.